**Q: I thought betas always meant wiring up a header myself. I'm using the Python SDK for the Claude Tag API, so where do I put it?**

You don't put it anywhere. Each request to the Claude Tag API, which configures Claude in Slack, has to carry the beta header value `experimental-claude-tag-2026-10-21`, but the SDK adds it on your behalf, and so does the `ant` CLI. This call needs no header code:

```python
import anthropic

client = anthropic.Anthropic()
workspaces = client.beta.organization.claude_tag.slack_workspaces.list()
```

If you build requests without the SDK or `ant`, you must include `experimental-claude-tag-2026-10-21` in the beta header yourself, on every request and not just the first. The API is available to Claude Enterprise organizations only.